**I was told Google always runs Claude on Google Cloud. Is that accurate? And what's the Azure option called?**

"Always" overstates it. Claude Models on Google Cloud are operated by either Anthropic or Google, and in both cases the billing goes through Google Cloud. On Azure, the offering is Microsoft Foundry, which serves Claude through Azure-native endpoints and bills through the Azure Marketplace. Each route lets a team keep its existing cloud account and billing: a Google Cloud team is billed through Google Cloud, while an Azure team reaches Claude through Foundry and is billed through the Azure Marketplace.